Since version 2.1.323, Claude Code can show a warning about a plugin when it starts, when `claude plugin list` is run, and when `claude plugin validate` is run. The cause is a plugin setting that the release deprecated but left working, so it continues to take effect while the warnings appear. That setting is the plugin's `agent` setting.